The CH9102 USB-UART driver is still a manual install on Windows, according to the m5-onboard skill in Anthropic's cwc-makers plugin, because WCH does not publish a winget manifest for it. Only M5Stack boards with a UART bridge need it: Basic, Fire, Core2 and StickC. The native-USB ESP32-S3 boards, namely Cardputer, Cardputer-Adv and CoreS3, enumerate as composite USB-CDC devices using Windows' in-box drivers and require no extra install.